A tunnel that still answers during a Helm update may be running on borrowed time. In a Claude Enterprise MCP tunnel install, the earlier pods keep serving only up to their next restart. This situation is a stalled rollout, and it should be corrected right away. To choose the repair, look at what one of the newly created pods reports as its status, for example `Init:Error`, `Init:0/1`, or `Running` without being Ready, and follow the fix that matches it.